The lowest base rates in the current Claude lineup start from $0.10 per million input tokens and from $0.50 per million output tokens, and they belong to Claude Haiku 5.5. Paying $2 for input and $10 for output buys Claude Sonnet 5.6. Twice that, $4 and $20, is the rate for Claude Opus 5.6, and $8 and $40 is the rate for Claude Fable 5.2. A 50% discount is available by using the Batch API.